**Ignoring the port for `localhost` as well as `127.0.0.1`**

Applying port-agnostic redirect matching only to `127.0.0.1` satisfies RFC 8252 section 7.3 but isn't enough for a connector that serves Claude Code. The port also has to be disregarded for `localhost`, despite RFC 8252 section 8.3 advising against that hostname. The reason is what Claude Code declares about itself: both `http://127.0.0.1/callback` and `http://localhost/callback` appear in its Client ID Metadata Document, published at `https://claude.ai/oauth/claude-code-client-metadata`, and its actual port varies per session.